# Scenario: will tracing still be supported after a Claude model or platform change?

A team runs a support agent on `claude-sonnet-4-6` through the Claude API and watches it with OpenTelemetry export. The API emits a span per model request and per tool use that it runs, for Messages API requests and Managed Agents sessions alike, and the team reads those spans in its observability platform without having altered application code. It is now weighing a move to `claude-sonnet-5-6`, possibly on another platform.

**The model question.** Both models support export. The complete supported set is `claude-sonnet-5-6`, `claude-sonnet-5-5`, `claude-sonnet-5`, `claude-sonnet-4-6`, `claude-haiku-5-5`, `claude-haiku-4-5-20251001`, `claude-opus-5-6`, `claude-opus-5-5`, `claude-opus-5`, `claude-opus-4-8`, `claude-opus-4-7`, `claude-opus-4-6`, `claude-opus-4-5-20251101`, `claude-mythos-5-2`, `claude-mythos-5-1`, `claude-mythos-5`, `claude-mythos-preview`, `claude-fable-5-2`, `claude-fable-5-1`, and `claude-fable-5`.

**The platform question.** Three platforms offer the feature, each at stable status: the Claude API, Claude Platform on AWS, and Claude Models on Google Cloud (Anthropic managed). The team can choose any of them and have export available.

**The retention terms.** Export is eligible for zero data retention (ZDR), though Covered Models are subject to restrictions. Eligibility also depends on the origin of each span, because a span is ZDR eligible to the same extent as the feature that generates it. Two further terms apply: HIPAA organizations can export metadata, and SDK spans travel directly from the developer's environment to the developer's exporter.